To show which step of a device check failed, the function can stop early and report a `stage` of `"permission"` or `"devices"` next to `ok: false` and the error. Permission for audio and video is sought before any listing of devices, and both results are tested for `error`:

```javascript
const permission = await prober.requestMediaDevicePermission({ audio: true, video: true });
if (permission.error) return { ok: false, stage: "permission", error: permission.error };

const devices = await prober.requestMediaDevices();
if (devices.error) return { ok: false, stage: "devices", error: devices.error };
```

Here `prober` is a Zoom Probe SDK `Prober` instance, and the approach comes from the Diagnostic Page Pattern example in the Zoom plugin's probe-sdk skill.